# Worked example: a Windows laptop and a Mac worker

A developer wants an existing Claude Managed Agents agent to run its tool calls on a Mac, using a self-hosted sandbox (beta) on the Claude API. She controls everything from a Windows laptop.

**On the laptop.** She installs the `ant` CLI inside Windows Subsystem for Linux (WSL) with `curl -fsSL https://platform.claude.com/install/ant.sh | sh`. A CLI sign-in made inside WSL is found by code that runs there, so she runs her Python in WSL too. Her Claude API key stays on this machine for creating sessions and reading queue stats. It never goes on the Mac, where agent tool calls could read it.

She creates the environment with the Python SDK. The Claude Console's Environments page offers the same choice under **Create environment**, **Hosting**, **Self-hosted**.

```python
client = anthropic.Anthropic()

environment = client.beta.environments.create(
    name="self-hosted", config={"type": "self_hosted"}
)
print(environment.id)
```

**On the Mac.** The environment worker, the process that serves the environment's queue of sessions, runs here. She generates an environment key in the Console, exports `ANTHROPIC_ENVIRONMENT_KEY` and `ANTHROPIC_ENVIRONMENT_ID`, and installs `ant`. Since `/workspace` can't be created on the read-only macOS root volume, she uses her home directory:

```bash
mkdir -p ~/workspace
ant beta:worker poll --workdir ~/workspace
```

Her agent has skills, so she adds that directory's full path to the agent's system prompt.

**Back on the laptop.** With `ANTHROPIC_API_KEY` set to the Claude API key, not the environment key, and `environment_id` holding the ID printed earlier, she reads the queue stats:

```python
stats = client.beta.environments.work.stats(environment_id)
print(f"workers_polling={stats.workers_polling}")
```

She looks for `workers_polling` of at least 1, which confirms that the Mac's worker is connected.